A network engineer at a logistics firm notices that Claude Code cloud sessions on the company's own hosts can't clone. The repository URLs use `git.example.com`, but inside the data center the same server answers under `git.internal.example.com`. This arrangement is called split-horizon DNS.

The self-hosted runner, the process that executes cloud sessions in a self-hosted environment (public beta on Team and Enterprise plans), handles it with `--git-host-rewrite <from>=<to>`. Before cloning, it rewrites `https://<from>/...` source URLs to `https://<to>/...`.

```bash
claude self-hosted-runner \
  --environment-secret-file /etc/runner/secret \
  --git-host-rewrite git.example.com=git.internal.example.com
```

Nothing is rewritten by default, because the flag starts unset. It is repeatable, so a second git server gets a second `--git-host-rewrite`. There is no environment variable for it, so the engineer has to put it on the runner's command line.